**Q: I'm new to video tooling. In the Bitmovin plugin for Claude, one skill is just called "bitmovin" with nothing after it. What is that one for?**

That is the plugin's hub skill for Bitmovin video infrastructure. The other five skills in the Bitmovin plugin each handle a specific job, such as starting a live encoding or producing an ad report, while `bitmovin` has a broad scope. It is meant for use when the user mentions Bitmovin, or asks about topics such as video playback, encoding, transcoding, streaming, player integration or video analytics. A general question about streaming or transcoding therefore falls within its stated scope, as does any mention of Bitmovin by name.